**Q: The MCP server in Claude's Zscaler plugin runs locally, right?**

Yes. The Claude marketplace listing for the Zscaler plugin includes a component named the Zscaler MCP Server and marks it "Runs on your computer," meaning the user's own machine. The server is one of three kinds of component in the plugin. There are also skills, such as `zcc-generate-logout-otp` and `zdx-analyze-application-health`, and slash commands, such as `/check-access` and `/audit-ssl`. The plugin as a whole is for managing the Zscaler cloud security platform, including its policies, connectivity problems, security configurations and incidents.